Finding exploitable flaws before an attacker does is the goal of a use case Anthropic offers to government cybersecurity teams. The security team receives findings ordered by risk, along with proposed fixes, and no patch goes ahead without that team's approval. The scanning of mission codebases, the ranking, and the drafting of fixes are done by Claude. Anthropic lists this under the heading "Fix vulnerabilities in mission systems."